Custom skills are reusable instructions that, in Zapier's case, encode how the product marketing team writes and thinks about positioning. Joe Stych, Zapier's Head of Product Marketing, said they make his Claude Cowork homepage workflow repeatable, since he does not have to re-prompt from scratch each time. He called treating Cowork as a conversation that ends the biggest mistake people make. At the close of every working session he asks, "what should we remember from this?" Claude captures the answer, he said, so that everything compounds.